**I have the IDs in `stop_reason.event_ids`, but `user.tool_confirmation` wants a `tool_use_id`. Do I need to look that up somewhere?**

No lookup is needed. In Claude Managed Agents (beta), you pass the ID from the idle event's list as `tool_use_id`. This Python loop goes inside the event loop of your tool confirmation handler, with `stop` holding the idle event's `stop_reason`:

```python
for event_id in stop.event_ids:
    client.beta.sessions.events.send(
        session.id,
        events=[
            {
                "type": "user.tool_confirmation",
                "tool_use_id": event_id,
                "result": "allow",
            }
        ],
    )
```

It allows every listed call. Use it only in a session that has no custom tools and doesn't run in a self-hosted sandbox. A subagent's idle event can also arrive before the calls it lists, and confirming such a call too early can return a 400 error.